**Porting our agent to Amazon Bedrock's bedrock-runtime. On the Claude API we passed `betas=[...]` in Python to get progress updates. What changes?**

The beta moves into the request body. On Amazon Bedrock (bedrock-runtime), list `thinking-display-updates-2026-08-18` in the `anthropic_beta` array, and keep `thinking.display` at `"updates"` to show the notes Claude writes between tool calls. The relevant body fields look like this:

```json
{
  "anthropic_beta": ["thinking-display-updates-2026-08-18"],
  "thinking": {"type": "adaptive", "display": "updates"}
}
```

Model coverage there, all in beta, matches the Claude API's nine: Claude Opus 5.6 and Opus 5.5, Claude Sonnet 5.6 and Sonnet 5.5, Claude Fable 5.2, Fable 5.1 and Fable 5, and Claude Mythos 5.2 and Mythos 5.1.